An endpoint administrator at an organization with the HIPAA configuration assumes that, now that members' work has moved to the cloud, nothing runs on their laptops anymore. Then a new task folder turns up on an office manager's computer.

This is expected. After unified Claude is on for a member, the tasks they start in a conversation run in the cloud. If Cowork is also on for that member, two kinds of task can still run on their computer through Claude Desktop:

- a new scheduled task
- a new task in an existing local project

The office manager may have created either one. Because Cowork (local mode) stores task data on the member's computer, and securing and deleting that data is the organization's responsibility, the administrator should keep managing those laptops for members who have both unified Claude and Cowork on.